**check-gateway fails every single time against our MCP server. Is my signing key broken?**

*We self-host Claude Managed Agents. Our MCP server won't even list tools unless the request carries the credential we keep in a vault. I've rechecked my agent token setup three times, and `cma-server check-gateway` still exits with code 1.*

The key may well be fine, because this failure is expected for that kind of receiver. The `check-gateway` command tests how a receiver handles valid and invalid agent tokens, the signed JWTs that name an agent, and it never includes a vault credential in its requests. A receiver that demands the vault credential before listing tools therefore makes the command fail on every run. Test that receiver in a real session instead. With an `agent_token_header` entry, the session sends the vault credential in `Authorization` and the token in `Agent-Identity-Token`.